**Rewriting "fix the bug"**

Suppose users of an application get a blank screen whenever they enter the wrong credentials at login. Typing only "fix the bug" leaves out where the problem is and what it looks like. A better prompt carries those details: "fix the login bug where users see a blank screen after entering wrong credentials". Anthropic gives this pair of prompts to illustrate its beginner advice for Claude Code, which is to make requests specific.